**Question:** I copied the ES256 line from a colleague's `openid-client` v5 setup into my NextAuth.js v4 project for Sign in with Claude. Same option name? Where does it go?

**Answer:** The name and value are identical in both JavaScript libraries:

```js
id_token_signed_response_alg: "ES256"
```

The location differs. With `openid-client` v5, it belongs in the client's metadata. With NextAuth.js v4, it belongs in the provider's `client` option. ES256 is the value you want because Anthropic signs an app's ID tokens with ES256 until the app is switched to RS256 in the Claude Console. The option sets what the library accepts and has no effect on how Anthropic signs. Keep in mind that Sign in with Claude is a Beta Service whose parameters can change.